A developer building a warehouse inventory assistant has started a Claude Managed Agents session over raw HTTP and is hunting for separate URLs: one to chat, one to return lookup results, one to approve actions. Managed Agents (beta header `managed-agents-2026-04-01`) uses a single endpoint for all three. The client makes a `POST` to `https://api.anthropic.com/v1/sessions/$SESSION_ID/events` with a JSON body holding an `events` array, and each event's `type` says what it is: `user.message`, `user.custom_tool_result` or `user.tool_confirmation`.

```bash
curl -X POST https://api.anthropic.com/v1/sessions/$SESSION_ID/events \
  -H "Content-Type: application/json" \
  -H "x-api-key: $ANTHROPIC_API_KEY" \
  -H "anthropic-version: 2026-10-21" \
  -H "anthropic-beta: managed-agents-2026-04-01" \
  -d '{"events": [{"type": "user.message", "content": [{"type": "text", "text": "Count the open restock orders"}]}]}'
```

One helper function that posts an `events` array therefore covers the assistant's chat messages, its tool output and its approvals.